The worker's `bash` tool runs `/bin/bash` directly and does not consult `PATH`. For that reason, every self-hosted worker in Claude Managed Agents (beta), whether the `ant` CLI worker or an SDK worker, requires a Linux or macOS host with Bash at that exact path. On macOS, the binary at `/bin/bash` is the system Bash 3.2.